**Q: My Claude Code Stop hook reads `command` from every background task and finds nothing for some of them. Shouldn't all entries have the same shape?**

They don't. Each entry in the `background_tasks` array describes one in-flight task, and several fields appear only for particular values of `type`:

- `command`, the shell command line capped at 1000 characters, exists for `shell` tasks and for `monitor` tasks that run a command.
- `agent_type`, the subagent type name, exists for `subagent` tasks.
- `server` and `tool`, the MCP server and tool names, exist for `monitor` and `MCP task` tasks.
- `name`, the workflow name, exists for `workflow` tasks.

Branch on `type` before reading these. For a `monitor` task, also test whether `command` is there, since the type alone doesn't guarantee it.